Certainty that a study intervention caused an adverse event can be graded in two categories or in five. The shorter option uses Related and Not Related. The longer one runs from Definitely Related through Probably Related, Potentially Related and Unlikely to be related to Not Related. In either case the examining clinician decides, relying on the timing of the event and on clinical judgment. Both options appear as customizable example text in the NIH/FDA protocol template bundled with the clinical-trial-protocol skill in Anthropic's anthropics/healthcare repository.